The configuration file of a hotel booking chatbot has a field for the model name, and its developer has been tacking dates onto names because he once saw `claude-haiku-4-5-20251001` and assumed every Claude model has a similar form. That assumption fails: among the current recommended models on the Claude API, Claude Haiku 4.5 is the only one that lists a separate dated full ID.

The identifier to use is the alias, the short undated name such as `claude-sonnet-5-6` for Claude Sonnet 5.6 or `claude-opus-5-6` for Claude Opus 5.6. Aliases are preferred wherever they are available, and all 18 current models have one, including `claude-haiku-4-5` for Claude Haiku 4.5. Guessed or constructed IDs cause API errors when they are incorrect, so he should remove the invented date suffixes and store the exact alias in the field.